**Our old enterprise checklist says to allow statsig.anthropic.com, Sentry, claude.ai and platform.claude.com. Should I copy those over for self-hosted runners?**

Leave them out. `statsig.anthropic.com`, `*.sentry.io`, `claude.ai`, and `platform.claude.com` appear in some older enterprise network checklists, but the runner in a Claude Code self-hosted environment (public beta on Team and Enterprise plans) doesn't reach them. They need no allowlisting for runner or session traffic.

Feature-flag fetches go to `api.anthropic.com`. The runner authenticates with the environment secret, the credential that registers runners, instead of interactive OAuth.

Two host-side flows do reach `claude.ai`: the one-line installer and interactive `claude auth login`. Run those from a host whose egress allows it, and don't widen session-container egress for them.